"Accept only tokens meant for Anthropic, and only from our one worker account." That is how the developer of a crossword-clue generator on Compute Engine states the requirement, without yet knowing how to write it down for the Claude API.

It belongs in the `match` block of a federation rule, part of Workload Identity Federation (WIF), which exchanges Google identity tokens for Claude API access tokens. For Google Cloud the block contains an `audience` string and a `claims` object:

```json
"match": {
  "audience": "https://api.anthropic.com",
  "claims": {
    "sub": "104892101234567890123",
    "email": "inference-worker@my-project.iam.gserviceaccount.com"
  }
}
```

`audience` must be the exact value the generator requests from the metadata server, so tokens issued for other consumers are rejected. Inside `claims`, `sub` is the Google service account's numeric unique ID and `email` is its address. The developer replaces both sample values with the worker's own.